**Q: I have the Fable 5.1 system card link saved. For 5.2 I just bump every `5-1` to `5-2`, correct?**

Changing the digits isn't enough, because the listed 5.2 address also gains a `/document/` segment. Here are the three system cards (Anthropic's detailed model documentation) that pair Claude Fable with Claude Mythos:

- Claude Fable 5.2 and Mythos 5.2: https://www.anthropic.com/document/claude-fable-5-2-mythos-5-2-system-card
- Claude Fable 5.1 and Mythos 5.1: https://www.anthropic.com/claude-fable-5-1-mythos-5-1-system-card
- Claude Fable 5 and Mythos 5: https://www.anthropic.com/claude-fable-5-mythos-5-system-card

Only the first has `/document/` after the domain. The 5.1 and 5 cards sit directly under `https://www.anthropic.com/`. Each card documents both the Claude Fable model and the Claude Mythos model of its version.